An energy-analytics firm provisions all AWS resources through an in-house system, so its platform developer can't simply run a supplied stack for the bucket that its Claude workspace will use. He needs to know what roles to define.

Enterprise Frontier Safeguards customer-owned storage on Amazon S3 (beta), which keeps Sealed Safety Data in your own bucket, has a path for this. In the Claude Console's **Connect storage** dialog, the **Create in AWS** step offers **Your own tooling**, which lists role ARNs.

1. Create one IAM role per listed ARN, named exactly as the ARN names it.
2. Copy each role's entire trust policy and its permissions from the CloudFormation template, downloaded by selecting **CloudFormation** in that step.
3. Find the `transcripts` role's permissions in `TranscriptsRolePolicy` and the `review` role's in `ReviewRolePolicy`.

He then sets the external ID and fills in his own values for the template's references.